The Sumo Logic plugin for Claude supports OAuth 2.0 for authentication and uses regional endpoints that are specific to the Sumo Logic deployment. It has one stated requirement: a Sumo Logic account with MCP Server access enabled. That access is enabled by default, according to the plugin's listing in the Claude marketplace.